Preserving a sampling value in a Claude batch job takes no rewrite on `anthropic` Python SDK 1.x: the key stays where it was. Type checkers complain because the TypedDict no longer lists `temperature`, `top_p` or `top_k`, yet `messages.batches.create()` sends whatever is in each request's `params`. Leaving the key is right only for code that relies on it, uses an accepting model such as `claude-sonnet-4-6` and sends API version `2023-06-01`. `extra_body` is not used for this case.

```python
params = {"model": "claude-sonnet-4-6", "max_tokens": 256, "messages": messages, "top_p": 0.9}
```